`merchant_agent/gates.py` holds the gates that limit which ids the merchant agent in anthropics/commerce-agents may act on. Staging a change accepts only listing ids and campaign ids that tools returned in the current session. A content edit has one more condition: it needs a `get_listing` read. For `apply_change` and `discard_change`, the only acceptable change ids are those that staging or `get_pending_changes` returned.